**Where do I see which workspaces got the batches download UI?**

*So I found an update saying the batches download UI visibility went to "selected", which is great, but it doesn't list any workspaces. Am I missing a field somewhere?*

The workspace IDs belong to a separate update. In Anthropic's Compliance API (`GET /v1/compliance/activities`), a `ClaudeOrganizationSettingsUpdated` activity lists changes in its `updates` array, and two types cover the batches download UI.

`batches_download_ui_visibility` records the visibility setting itself. Its `current_value` and `previous_value` are each `"all"`, `"none"`, `"selected"`, `"unspecified"` or null.

`batches_download_ui_enabled_workspace_ids` records a change to the workspace IDs enabled for that UI. Its `current_value` and `previous_value` are arrays of strings, or null. The value fields are optional on both types, so handle the case where one is absent.